**Deleting an MCP default does not restore it**

An MCP server's tools are on by default for a Managed Agents agent on Amazon Bedrock when nothing is specified, because the setting's default is true. Once a value has been written, deleting that line from the Terraform configuration leaves the current value in place, though a later edit or move of the list entry can reset it. This behavior applies to `enabled` under `tools.mcp_toolset.default_config` in the Anthropic Terraform provider's `anthropic_beta_bedrock_agent` resource.

```terraform
default_config = { enabled = false }
```